A scheduled-task run, or any other unattended Code session, could no longer launch a dev server in the Browser preview as of Claude Desktop v1.28929.0 (2026-08-11). For the remaining sessions, that version reduced prompts to one approval per distinct dev server command. Five days earlier, v1.26832.0 (2026-08-06) had made every new start ask, made a crashed server ask again rather than silently restart, and taken away the approval option named "Always allow".